Kwame runs customer support for a writing-assistant product. Each morning he wants a list of only the restricted and banned user profiles in his organization, and his script currently fetches every profile from the Claude API and discards most of them.

The List User Profiles endpoint, `GET /v1/user_profiles`, filters on this with the `enforcement_status[]` query parameter. It returns only profiles whose `enforcement_status` is one of the given values: `unrestricted`, `pending`, `restricted` or `banned`. Repeating the parameter matches any of several:

```bash
curl -g "https://api.anthropic.com/v1/user_profiles?enforcement_status[]=restricted&enforcement_status[]=banned" \
    -H 'anthropic-version: 2026-10-21' \
    -H "Authorization: Bearer $ANTHROPIC_API_KEY"
```

The parameter is rejected with `invalid_request_error` under the `user-profiles-2026-09-04` beta header and earlier ones. Filtered pages can also be short or empty before the end, so Kwame's script should continue until `next_page` is `null`.